An icon generator on the Claude API searches a style library, reads the results and then draws an SVG. Its developer wants the results page of an eval hillclimb (rounds of changes, each scored on the eval cases) to contain every transcript, search result and drawing in one file.

Inlined, that material multiplies by cases x reps x rounds, and the page balloons. Claude Platform's hillclimb workflow therefore keeps transcripts, tool results and large artifacts as links on an extra results page, the static HTML page beyond `report.html`. Only the artifact a grade depends on is shown inline, here the final icon, and model-written SVG appears only as an `<img>`. An artifact from the held-out test split is linked, never embedded. A side-by-side transcript view is an extra, added when the user asks for it.